**Direct API or `HTTPS_PROXY` sessions and server-side auto mode**

For Claude Code self-hosted runners whose sessions reach the Anthropic API directly or via `HTTPS_PROXY`, keeping experimental betas disabled also keeps auto mode's server-side checks off, and setting `CLAUDE_CODE_AUTO_MODE_SERVER=1` won't change that. First make sure any proxy accepts beta features. After that, delete the variable responsible, `CLAUDE_CODE_DISABLE_EXPERIMENTAL_BETAS`. This is part of the auto mode update for self-hosted environments, which Team and Enterprise plans use in public beta.